If every session check on a self-hosted Claude Managed Agents server fails at once even though the **Risk detection** page is visible, look at `inference.provider`, because the value `gateway` produces exactly that behavior. Other configurations rule the feature out altogether. A server that's configured for several tenants, a server that rejects calls carrying no workspace, and a deployment that relies on its own authorization service all lack risk detection, the feature that flags risky agent sessions.